A paralegal finishes assembling the quality-check write-up on a batch of machine-extracted contract clauses and wonders whether it can be forwarded widely or saved in a general folder. It contains mostly counts and an error rate, so it looks harmless. The ai-tool-handoff skill in Anthropic's corporate-legal plugin (claude-for-legal repository) warns otherwise. Its QA summary is derived from virtual data room (VDR) documents that are privileged, confidential, or both, and it inherits their privilege and confidentiality status. In the skill's words, "distribution beyond the privilege circle can waive privilege." Its instruction is direct: "Store with the matter's privileged files." The paralegal therefore files the summary of the Luminance or Kira results alongside the matter's privileged material and does not send it beyond the privilege circle.